Background sessions in Claude Code handle a carried workflow differently since version 2.1.300. A background session now resumes that workflow through the Workflow tool's approval. Previously the session ran the carried workflow from the handoff file, and the 2.1.300 changelog lists the approval route as its replacement.